# Decision Guide: Which Inversion Strategy Fits Your Obstacle?

This guide follows the Problem Inversion Strategies reference (Skill 7) in the scientific-problem-selection skill of Anthropic's Bio-Research plugin. Its workflow has four phases: identify the obstacle, select a strategy, apply the strategy, and evaluate alternatives. The first two phases settle which strategy to use.

**Start by classifying the obstacle (Phase 1).** Describe what is blocking you. Record its type as technical, biological, competitive or interpretive, and its severity as run-of-mill, existential or end-stage.

**Then match it to a strategy (Phase 2).**

| Your situation | Recommended strategy |
|---|---|
| A technical barrier in the middle of the project | Strategy 1: unfix parameters |
| The original goal can't be achieved | Strategy 2: comparable goal |
| You have data but it is unclear what it means | Strategy 3: answer seeking question |

**If you land on Strategy 1.** Unfix Parameters (In Crisis Mode) is meant for run-of-the-mill execution issues. It brings the technique covered in Skill 4 into a crisis: a fixed parameter that you have treated as "sacred" is allowed to float. Go through your fixed parameters one at a time with three questions. What if this floated? What alternatives exist? Which would be easier, faster or more informative?

A lecture example in the reference shows the result. A project on spatial transcriptomics of APC-T cell interactions in the tumor microenvironment was stuck with its technique, cell types and context all fixed. Releasing the technique raises the question of what else could measure these interactions. Releasing the cell types asks what other interactions matter in tumors, and releasing the context asks where else APC-T interactions matter.